**`assess_risk_level`: inputs, JSON output and downstream uses**

`assess_risk_level(message, unsafe_categories)` is Anthropic's Python example of risk-level moderation with the Claude API. It assembles a prompt from the message, the unsafe categories and instructions for evaluating risk, and asks Claude for JSON holding the risk level, the violated categories and an optional explanation. With `assessment` as the parsed reply, the values are read like this:

```python
risk_level = assessment["risk_level"]
violated_categories = assessment["categories"]
explanation = assessment.get("explanation")
```

A larger system can use the level to filter content automatically or to flag comments for human review.